A mapping company's tile-metadata server speaks only HTTPS, and its certificate was signed by an in-house certificate authority (CA). The developer has written an `https://` internal URL in the route, the line that points the Claude Enterprise MCP (Model Context Protocol) tunnel at this server, and wonders whether more is required.

An `https://` route also needs CA trust in the proxy settings, and the choice depends on the CA. For a public CA, or one that you added to the proxy's image, set `upstream.tls.include_system_cas` to `true`:

```yaml
upstream:
  tls:
    include_system_cas: true
```

For any other private CA, set `upstream.tls.ca_file` to a bundle that holds the CA and is mounted in the proxy's container. The in-house CA was never added to the image, so `ca_file` applies here. If a bundle already exists, the new CA joins it and the current CAs stay.